Teams that would rather not build and look after their own scheduler can let self-hosted Claude Managed Agents start agents at the times they choose. Repeating jobs then happen unprompted, and every run gets a fresh session that the self-hosted server creates. This capability is called a scheduled deployment. Check how your server handles authorization before planning around it, because a server that uses your own authorization service instead of the built-in roles doesn't offer the feature.